**Three levels of an `mcp_oauth` credential (Claude Managed Agents, Ruby SDK)**

An `mcp_oauth` credential, the OAuth credential type for MCP servers in a Claude Managed Agents vault (beta), is a hash within a hash within a hash. Level one, `auth`, has `type`, `mcp_server_url`, `access_token`, `expires_at` and `refresh`. Level two, `refresh`, has `token_endpoint`, `client_id`, `scope`, `refresh_token` and `token_endpoint_auth`. Level three, `token_endpoint_auth`, has `type` and `client_secret`.

```ruby
auth = {
  type: "mcp_oauth",
  mcp_server_url: "https://mcp.slack.com/mcp",
  access_token: "xoxp-...",
  expires_at: "2026-04-15T00:00:00Z",
  refresh: {
    token_endpoint: "https://slack.com/api/oauth.v2.access",
    client_id: "1234567890.0987654321",
    scope: "channels:read chat:write",
    refresh_token: "xoxe-1-...",
    token_endpoint_auth: {type: "client_secret_post", client_secret: "abc123..."}
  }
}
```